**Frequently asked questions: conversation history with the Claude API advisor tool (beta)**

The advisor tool is a server-side tool that lets the model named in a request, called the executor, consult a second model. The outcome of each consultation appears in the response as an `advisor_tool_result` block.

*What switches the feature on?* A beta flag. In the Python SDK, call `client.beta.messages.create(...)` and pass `betas=["advisor-tool-2026-03-01"]`. A raw HTTP request carries the header `anthropic-beta: advisor-tool-2026-03-01` instead.

*May I keep only the text of each reply in my history?* No. The next turn needs the whole of `response.content` back in `messages`, with every `advisor_tool_result` block included:

```python
def run_turn(client, model, tools, messages):
    response = client.beta.messages.create(
        model=model,
        max_tokens=4096,
        betas=["advisor-tool-2026-03-01"],
        tools=tools,  # includes the advisor tool definition
        messages=messages,
    )
    messages.append({"role": "assistant", "content": response.content})
    return response
```

*Do old advisor blocks break a request that no longer lists the tool?* The blocks raise no error, provided that the request still sends the `advisor-tool-2026-03-01` beta so that they are accepted. The model simply has no advisor to call on that turn. The removal itself can still produce a 400, either because an advisor call is pending or because the edit to `tools` invalidates thinking blocks already in the history.

*When does a call count as pending?* After a `pause_turn`, or when there is `tool_use` in the same turn. A request sent at that point without the advisor in `tools` returns a 400, so the follow-up request has to list the tool.